`claude_tag_metrics` is an optional object on rows of the Claude API's beta List User Activity endpoint (`GET /v1/organizations/analytics/users`, Claude Enterprise plan, `read:analytics` scope). The example response gives it two fields, `active_day_count` and `active_message_count`. It covers Claude Tag activity in Slack only for users who have linked a Claude account. Activity by unlinked Slack users appears only in the `/summaries` Claude Tag counts, so these rows do not add up to those counts. Deployments that do not offer Claude Tag reporting omit the object.